Clinical data moves over two legs when an agent reads from an electronic health record system (EHR) through mcp-server-fhir from anthropics/healthcare. The first leg, the FHIR API, is direct, because the server is a subprocess on the user's machine that talks to the EHR itself. The second leg begins when tool results go back to the calling agent and enter its conversation with its LLM provider. For that second leg, the project's README asks deployers to "handle that leg under the appropriate agreement for your deployment," adding, "This README is not compliance advice."